Priya sells kitchen goods on both Amazon and Walmart and has no marketing staff. She uses Claude daily and wonders whether something she can add to it will help run her paid product ads on both retailers.

Adspirer Retail Media Ads is a plugin listed on the Claude marketplace at claude.com that covers this work. It acts as a retail media agent for Amazon Ads (also called Amazon Advertising) and Walmart Connect, which are the two ad systems Priya needs. Its listing describes it as "an AI performance marketer for retail advertising that works like a member of your team." To start, she opens the plugin's marketplace page, https://claude.com/marketplace/plugins/adspirer-retail-media-ads, and selects "Add to Claude."